**Q: I figured skills and MCP servers are infrastructure, so in Claude Managed Agents they'd be configured wherever the sandbox is configured. Correct?**

No, they belong to the agent. In the Claude Managed Agents beta, an agent consists of the model, the system prompt, the tools, the MCP servers and the skills. The environment is a separate concept that configures where sessions run, a session being a running instance of the agent.

This Python SDK call creates an agent with a model, a system prompt and tools, and it contains nothing about location:

```python
from anthropic import Anthropic

client = Anthropic()

agent = client.beta.agents.create(
    name="Coding Assistant",
    model="claude-opus-5-6",
    system="You are a helpful coding assistant. Write clean, well-documented code.",
    tools=[
        {
            "type": "agent_toolset_20260401",
            "configs": [
                {"name": "web_search", "enabled": False},
                {"name": "web_fetch", "enabled": False},
            ],
        },
    ],
)
```